Finding out which agent is behind a thread in a Managed Agents session on Amazon Bedrock is possible from the thread list itself. The sample response of List Session Threads (Claude API, beta Managed Agents API) shows an agent whose `name` is "Researcher" at `version` 1, with its `description`, `system` text, `model`, `tools`, and empty `skills` and `mcp_servers` arrays. Its `id` begins with `agent_` and its `type` is `"agent"`. All of these details are grouped in the thread's `agent` object.